**Q: I have a photo of a person and a separate photo of a product, and I'd love one image of them holding it. What does that look like in the QuickDesign CLI?**

Use `quickdesign image generate` with `--model nano-banana-2` and pass each photo through its own `--reference-image` flag. In the `-p` prompt, refer to the photos by the labels `@Image1` and `@Image2`. Options such as `--aspect-ratio 9:16 --resolution 2K` set the shape and size, and the command ends with `-o` for the output file plus `--wait`. The same pattern handles angle changes and state changes.

```bash
quickdesign image generate \
  --model nano-banana-2 \
  --reference-image ~/path/to/avatar.jpg \
  --reference-image ~/path/to/product.jpg \
  --aspect-ratio 9:16 --resolution 2K \
  -p "@Image1 holds a product matching @Image2 exactly. ..." \
  -o ~/output.png --wait
```